**A colleague says plain `runc` is just as good for Claude Managed Agents sandboxes on our self-hosted cluster, since a container is a container. True?**

No. Under `runc`, each sandbox shares the kernel of its node, which isolates it less than gVisor or Kata would. Those sandboxes are where the agent's shell and file tools run.

Self-hosted Claude Managed Agents offers `runc` as a fallback for Amazon EKS, Azure Kubernetes Service, or generic clusters whose nodes can't run gVisor or Kata. Where the nodes can run a sandboxed runtime, follow the standard setup: gVisor's `runsc` on EKS, Pod Sandboxing on AKS, or a RuntimeClass named in `runtimeClass.name` on a generic cluster.